**Do I have to remind Claude to use my custom skill every time? And if a coworker gets it, does it work for them too?**

No reminder is needed, and yes, it works for them. You write a custom skill once, as a folder with a `SKILL.md` file whose `description` says what the skill is for. From then on, Claude applies the skill whenever a request matches that description. The same holds for anyone you share the skill with: when one of their requests matches the description, Claude applies the skill for them just as it does for you. Since the match is made against the description, a request that doesn't fit it won't bring the skill in.